A plugin author who wants Claude to generate an agent has to describe the agent first, and four things are recommended for that description. It should name a specific task, say when the agent ought to be triggered, mention the context of the project, and spell out what output is expected. These four recommendations appear under "Tips for Effective Agent Generation" in the AI-Assisted Agent Generation Template, which ships in the plugin-dev plugin of the anthropics/claude-plugins-official repository.